**Client-side versus server-side compaction**

Client-side compaction and server-side compaction both summarize a Claude conversation, but in different places. The client-side form relied on an extra request sent by the client. The server-side form produces the summary inside the Claude API. The TypeScript and Ruby SDK versions for API version `2026-10-21` remove client-side compaction from their tool runner (`client.beta.messages.toolRunner` in TypeScript, `client.beta.messages.tool_runner` in Ruby), favoring the server-side form.